Reviewing a DPA, the agreement that governs data protection obligations, involves a controller/processor question about which side the team is on. A review of vendor AI terms in Anthropic's ai-governance-legal plugin has no such switch, since the team is always the buyer or deployer looking at terms written by the vendor. This constant direction is built into the vendor-ai-review skill in the claude-for-legal repository.